A team that already knows the limitations Claude has when working with images can carry that knowledge over to documents. The same limitations and considerations hold when the input is a PDF full of diagrams, photos, or tables. The reason is a dependency: the PDF support feature of Claude Platform relies on Claude's vision capabilities, which makes reading a PDF subject to the constraints of any other vision task.